**My spreadsheet ranks our Claude Enterprise custom roles by number of permission rows, broadest first. Any flaw in that?**

Yes, row count can put your broadest role near the bottom. A blanket grant is an `organization` permission whose action is `capability_access_all` or `capability_access_all_ga`, and the Admin API lists it as a single row without expanding it into individual features. Tallying only the features named in other rows understates such a role.

Treat the blanket row as covering everything its variant describes: every product feature for `capability_access_all`, or every feature not labeled beta or research preview for `capability_access_all_ga`. Don't overcount either. Neither row covers model access, `permission_`-prefixed admin-panel permissions or `inference_hooks_inspection`, and a role holds that last one only through a row naming it.